**Troubleshooting Claude data residency: errors and billing surprises**

The `inference_geo` parameter selects where Claude inference runs: `"us"` for US-only infrastructure or `"global"` for any available geography.

**A request with `inference_geo` returns a 400 error.** Look at the model first. Support begins with Claude 4.6, and anything older refuses the parameter. Remove it for those models, which are billed at standard pricing.

**`"global"` returns a 400 error on a supported model.** A geo outside the workspace's `allowed_inference_geos` list is rejected. This happens in organizations that once opted out of global routing, because their workspaces were migrated automatically to `allowed_inference_geos: ["us"]` and `default_inference_geo: "us"`. To adopt global routing for its better performance and availability, add `"global"` to the allowed list and make `"global"` the `default_inference_geo`.

**Long prompts on Claude Haiku 5.5 cost more than 1.1x the ordinary price.** Prompts over 100,000 tokens have higher long-context prices on that model, and the 1.1x multiplier for `"us"` is applied to those prices.

**Priority Tier capacity drains faster than token counts suggest.** Under a Priority Tier commitment, a token consumed with `inference_geo: "us"` counts as 1.1 against the committed tokens per minute (TPM). Prompt caching multipliers alter burndown in a comparable way.

**The Workspace geo field can't be edited.** Workspace geo, which covers data at rest and endpoint processing, is fixed at workspace creation, and `"us"` is currently its only value.